**Troubleshooting: an Opus executor rarely calls the advisor tool**

*Applies to:* the advisor tool (`advisor_20260301`, beta header `advisor-tool-2026-03-01`) on the Messages API, with an Opus model such as `claude-opus-5-6` as the executor, meaning the model that performs the task and may consult a stronger advisor model.

*First check:* confirm that calls are really missing. Opus executors usually consult the advisor about as often as they should, unprompted. Look for tasks where a second opinion would have improved the result and none was requested.

*Fix:* if under-calling is confirmed, add Anthropic's two-paragraph checkpoint to the system prompt.

```text
Call advisor for design, architecture, and risk questions where you won't touch a file. If your response would be analysis or a recommendation with no other tool calls, call advisor first. That judgment call is exactly where a second opinion is highest-value. (This does not apply to simple factual lookups or arithmetic; those you answer directly.)

Hard rule: your first write_file, edit_file, or state-changing bash call on a task must be preceded by an advisor call in the same or an earlier turn. Read-only orientation commands (ls, cat, grep, find) are not state-changing. This is a checkpoint, not a difficulty judgment. It applies to one-line edits too.
```

Paragraph one covers answers that are pure judgment, and its parenthesis keeps simple lookups and arithmetic away from the advisor. Paragraph two gates the first change of state.

*Side effect:* Anthropic tested a close variant, which did not yet exempt read-only commands. Pass rates on under-calling tasks rose roughly 7 to 10 percentage points, but Opus also over-called on tasks whose opening action needs no planning. Across a mixed workload the two effects left results roughly flat.